Why do modernization programs fail, and what is different once agents carry out the work? Anthropic's Applied AI and Claude Code teams take up both questions, and they pair the discussion with lessons from real enterprise modernization efforts, including ones in regulated industries. These subjects are on the agenda of the on-demand Anthropic webinar called "Modernizing Legacy Code with Claude Code."